An auction-catalog builder expects structured lot descriptions, but one run in a great many ends with something unusable and no obvious cause.

Rarely, a response doesn't match your schema. Models later than Claude 5.5 can report this with the stop reason `schema_enforcement_failed`. The Claude SDK tool runner (beta), which automates the tool-calling loop, exits at that stop reason unless your code changes the messages in that turn. With a JSON output format, it can raise a parse error instead, so handle that path too. In Python, check the final message:

```python
final_message = runner.until_done()
if final_message.stop_reason == "schema_enforcement_failed":
    print("Schema mismatch; retry with a new runner.")
```

To retry, start a new runner whose messages leave out the failed turn.